Immaterial demand letters, in the litigation-legal plugin of Anthropic's claude-for-legal repository, stay only in the `demand-letters/` folder. They do not enter the portfolio of tracked matters that the plugin keeps under `matters/`. Their files remain a work-product record all the same; in the words of the folder's README, "They're still a work-product record — just not portfolio-tracked."